**Q: The structured outputs example I saw used `claude-opus-5-6`. Can I do the same feedback classification with Sonnet or Haiku?**

Yes, both families have supported models. Structured outputs on the Claude API makes Claude's response follow a JSON schema that you send with the request, and it isn't limited to Opus.

On the Sonnet side, it works with `claude-sonnet-5-6`, `claude-sonnet-5-5`, `claude-sonnet-5` and `claude-sonnet-4-6`. For Haiku, the supported models are `claude-haiku-5-5` and `claude-haiku-4-5-20251001`.

In the Python SDK, set the `model` argument of `client.messages.parse()` to one of those IDs, for example `model="claude-haiku-5-5"`, and pass your Pydantic schema class as `output_format`. The parsed classification is then read from `response.parsed_output`.